**I convert my .docx files to text before sending them to Claude. Do my CSV exports and Markdown notes need the same conversion step?**

They don't. Files such as .csv and .md are already plain text, so you can upload them with an explicit `text/plain` content type and use them as documents in the Claude API. The detail to get right is stating the content type as `text/plain` when you upload.

Conversion is for formats that the Messages API `document` block doesn't support, such as .docx and .xlsx. Those have to be turned into plain text and included directly in the message content. A CSV export or a Markdown note can skip that work.